An engineering manager, Lindiwe, is deciding whether one plugin can serve her designers, analysts and code reviewers alike. She wants to know which starting points exist for building interactive browser tools before she suggests it to the team.

The playground skill in Anthropic's claude-plugins-official repository builds playgrounds, which are single HTML files with controls, a live preview and a prompt to copy back into Claude. It lists six templates in its `templates/` folder:

- `design-playground.md`
- `data-explorer.md`
- `concept-map.md`
- `document-critique.md`
- `diff-review.md`
- `code-map.md`

The skill tells Claude to load the template that matches the user's request and follow it. A request outside these six is still covered, because the skill says to use the closest template and adapt it when the topic doesn't fit any of them cleanly.